`/phone/users/batch` is the Zoom Phone API path for handling users in bulk. The Phone reference in the partner-built Zoom plugin shows two methods on it: `POST` batch adds users, and `PUT` updates multiple users' properties in batch. The parent path, `/phone/users`, answers a `GET` request with the list of phone users.

```
GET  /phone/users         listPhoneUsers
POST /phone/users/batch   batchAddUsers
PUT  /phone/users/batch   updateUsersPropertiesInBatch
```